# Decision guide: does this MCP SEP need a conformance test?

SEP-2484 (created 2026-03-27) added a conformance test requirement to the Model Context Protocol (MCP) proposal process. A conformance test states what every implementation must do as executable assertions. The questions below follow the design as accepted.

**Did the SEP reach `Final` before SEP-2484 took effect?** If so, nothing is owed. The rule is not retroactive, though anyone may still contribute tests for such a SEP.

**Is it a Process or Informational SEP?** Those types are exempt. The requirement applies to Standards Track SEPs.

**Can a conformant peer detect the change?** This question sets the scope. A detectable change needs a merged scenario before `Final`, and a Standards Track SEP without observable protocol behavior is exempt, with the exemption documented in the SEP. Size does not decide the matter. Gating only "major" SEPs was turned down because "major" is a matter of opinion, whereas observability has a yes-or-no answer.

**Is the SEP still waiting for Core Maintainer review?** A scenario is optional at this stage. Authors are encouraged to write one, particularly when the behavioral requirements are complex, because the exercise sharpens MUST and MUST NOT language and brings out edge cases. For a small SEP, the upfront work may not be worth it.

**Does the SEP touch authentication flows, input validation or transport security?** No additional security tests are mandated. Coverage follows what the SEP's own MUSTs require. Tests in these areas still help the ecosystem, because they catch regressions in security-relevant behavior.